A community radio station logs each song as a record with artist, title and airtime. The developer added private annotations to the field definitions for a form builder, and the code writes every reply straight to the playlist database without checking it. Track details come from an MCP server. The project is moving to Claude Sonnet 5.6.

Three steps apply from any starting model. Two concern apps that use structured outputs or strict tools, the features that tie model output to a schema. Nonstandard keywords, such as those form-builder annotations, come out of the schemas. The code also handles output that fails the schema, so the database write needs a check and a path for a reply that doesn't match.

The third step concerns the server's name: if the API rejects an MCP server, the developer renames it.